A developer inherits a years-old sales-email agent, moves it to Claude Fable 5.1, and suspects it rewrites history somewhere among thousands of lines. That matters because of preserved thinking, the Claude API check that drops `thinking` blocks or fails requests when earlier turns change.

The Claude API skill has a workflow for an existing harness like this one:

```
/claude-api preserved-thinking-migration
```

It finds which edits this harness makes, proves them with the API's own response, fixes them one at a time, and proves each fix the same way. The cycle is scan, measure, fix, re-measure.

Step 0 sets the scope, the quality bar and the baseline. Step 4 ends with two deliverables: the break profile and the changes. Along the way the developer sees ranked causes and the measured result of each fix.